**Q: Zoom Meeting SDK, Windows, C++. What should the message pump look like?**

The partner-built Zoom plugin's `zoom-meeting-sdk-windows` skill uses two nested loops. The outer `while (!g_exit)` loop keeps the program alive. The inner loop drains all pending Windows messages with `PeekMessage(&msg, NULL, 0, 0, PM_REMOVE)`. When a message is `WM_QUIT`, it sets `g_exit = true` and breaks; any other message goes through `TranslateMessage(&msg)` and `DispatchMessage(&msg)`. After each pass, the thread sleeps 100 milliseconds with `std::this_thread::sleep_for` to avoid busy-waiting.

```cpp
MSG msg;
while (!g_exit) {
    while (PeekMessage(&msg, NULL, 0, 0, PM_REMOVE)) {
        if (msg.message == WM_QUIT) {
            g_exit = true;
            break;
        }
        TranslateMessage(&msg);
        DispatchMessage(&msg);
    }
    std::this_thread::sleep_for(std::chrono::milliseconds(100));
}
```